`x-zm-signature` and `x-zm-request-timestamp` are the two headers used to verify a Zoom webhook, according to the webhooks runbook in the partner-built Zoom plugin of Anthropic's knowledge-work-plugins repository. The runbook says to verify `x-zm-signature` with the raw request body. It also says to use `x-zm-request-timestamp` and to reject requests whose timestamps are stale.